On a recruiting startup's interview page, the camera is on and no errors appear, yet the box where the candidate should be visible stays empty. The front-end engineer has called the attach function but has done nothing with its result.

That missing step explains the empty box. In the Zoom Video SDK for Web, `stream.attachVideo(userId, quality)` is awaited and returns a video element, and the app then adds that element to a container in the DOM. The rendering guide of the Zoom plugin, a partner-built Claude plugin in Anthropic's `knowledge-work-plugins` repository, does this with `appendChild()`:

```javascript
const element = await stream.attachVideo(userId, VideoQuality.Video_360P);

const container = document.getElementById(`video-${userId}`);
if (container) {
  container.appendChild(element);
}
```

The engineer needs both parts: `await` to receive the element, and `appendChild()` to place it. The example looks up a container named after the user's ID and appends only when that container exists.